A game studio plans to localize thousands of dialogue lines by splitting the script among many agents, then running a consistency pass over the translations. The developer estimated usage from a trial with a single agent and has set no spending limit for the full run.

The design uses dynamic workflows in Claude Managed Agents (beta), where many agents work through a job's pieces in phases. Every agent in such a run uses tokens, which means the single-agent trial shows only part of the picture. The translators and the reviewers all consume tokens of their own.

For that reason the session needs a budget, and the studio should set one as part of planning the run. The budget's amount is expressed in cents, so a value of "500" means $5.